`provider_config.type` and `provider_config.project_number` identify the cloud and the project when you use the Admin API to register an External Storage, Anthropic's record of a bucket for customer-owned storage in Enterprise Frontier Safeguards (beta). For Google Cloud, set `type` to `gcp`. Set `project_number` to the project's number written as a string. A project ID in that field is refused.

```json
{
  "type": "gcp",
  "project_number": "123456789012",
  "bucket_name": "acme-claude-retention",
  "region": "us-east5"
}
```